Karim, a lab's research software engineer, wants an agent to inspect analysis code but never alter it. Two similar-looking settings confuse him, and he is unsure which one removes the ability to write.

The Scheduled Repository Reviewer recipe in the Claude Agent SDK cookbook (anthropics/claude-cookbooks) separates them. In the Claude Agent SDK, `tools` decides which built-in tools exist, while `allowed_tools` decides which ones run without prompting. The first setting is about availability and the second is about approval.

To make a read-only agent, the recipe restricts both settings to the same three tools: `Read`, `Glob` and `Grep`. That leaves the agent with no write tool, and the three that remain run without a prompt. Karim can see it applied in `scheduled_repository_reviewer/scheduled_repository_reviewer.ipynb` in the `claude_agent_sdk` folder.